**Comparing the six attributes of an RBAC Group item**

In the Anthropic Terraform provider, which is in public beta, each entry that the `anthropic_beta_rbac_groups` data source places in `items` has six attributes. All six are read-only, yet they differ in type and in what they describe.

| Attribute | Type | Content |
|---|---|---|
| `created_at` | String | RFC 3339 timestamp of the group's creation |
| `id` | String | ID of the RBAC Group |
| `name` | String | Name of the RBAC Group |
| `role_ids` | List of String | RBAC Role IDs attached to the group |
| `source_type` | String | How the group was created |
| `updated_at` | String | RFC 3339 timestamp of the group's last update |

Five attributes are plain Strings, and `role_ids` is the only list. It also links a group to something else, namely the RBAC Roles attached to it. Those attachments are managed in the admin settings, so this API reports them and does not change them.

The two timestamps share a type and a format but answer different questions. `created_at` tells when the RBAC Group was created, while `updated_at` tells when it was last updated. Each is delivered as a String in RFC 3339 form.